**Q: I pasted a log into the Claude Code chat box in VS Code and got a notice about removed characters. I assumed pastes were sent exactly like typed text. Aren't they?**

Not since Claude Code 2.1.280, released September 22, 2026. That version made the VS Code chat box mark any paste longer than 800 characters, or containing more than 2 line breaks, so that Claude can tell it apart from what you typed. It also started removing invisible Unicode formatting and tag characters from pasted text, and the notice you saw reports that removal. Those same characters are stripped from anything else in the prompt before it is sent.